**`apiKey()`, `authToken()` or `fromEnv()`: where the credential comes from**

These Anthropic Java SDK methods cover the ways a client obtains its credential for the Claude API. `apiKey()` takes a Developer API key. `authToken()` takes an access token, such as one that federation issues. `fromEnv()` can find a credential from a CLI sign-in or from Workload Identity Federation, and then neither of the other two options needs a value. A client that ends up with no credential receives a 401 error from the API.

```java
AnthropicClient client = AnthropicOkHttpClient.builder()
    .apiKey("my-anthropic-api-key")
    .build();
```